Each `code` or `cli` value in a Claude apps gateway policy is a full Claude Code `managed-settings.json` document expressed as YAML. Its schema matches what you would deploy via MDM or `/etc/claude-code/managed-settings.json`. The CLI applies the delivered document at the managed tier, above user and project settings and in place of server-managed settings. For that reason it ignores settings restricted to OS-level policy sources, including `policyHelper` and `wslInheritsWindowsSettings`.